The Claude assistant that relays trade pre-clearance decisions to employees has a second use, according to Anthropic's guide "The AI investment firm". It can also answer questions about the firm's compliance manual, and it cites its sources when it does. One assistant thus covers both pre-clearance outcomes and policy questions.